The TRES Finance `organizationBalance` GraphQL query accepts two arguments for balance reports as of a past date, as the tres-report-create skill of the TRES Finance plugin for Claude Code describes:

```
balanceDate: DateTime
commitId: UUID
```

`balanceDate` reconstructs balances at that date, which is the Time Capsule path; a request for `RAW_BALANCES` with `balanceDate` is promoted to `HISTORICAL_BALANCE`. `commitId` pulls from a specific commit snapshot. When both are omitted, the report shows current balances.